To hear about server certificate renewal failures on a Helm install of the Claude Enterprise MCP tunnel stack, alert on failed Jobs from the CronJob that performs the renewal, `mcp-tunnel-cert-renew`. The alert matters because the warning on the tunnel's page in claude.ai never covers the server certificate. It is relevant to installs using a setup token or your own certificate authority.